**Q: My Inference hooks archiver writes the transcript to storage and then returns allow. That order feels natural. Should I flip it?**

Yes, flip it: send `{"action": "allow"}` first and persist the frame (the payload Anthropic posted) afterward. Inference hooks, offered only to Claude Enterprise organizations, add your server's round trip to the latency of every governed request under enforcement. An always-allow archiving server already knows its verdict, so waiting on storage only delays the user. Answering before you persist keeps your round trip out of the user's critical path.

A slow write before the reply also uses up the verdict timeout, which is 5,000ms by default for prompts and tool calls. A timeout counts as a webhook failure, and sustained failures trip the circuit breaker that stops enforcement.